# Scheduled jobs in the TypeScript Agent SDK: creating and listing

The Claude Agent SDK for TypeScript (`@anthropic-ai/claude-agent-sdk`) documents an output type for each built-in tool. Two of these tools describe scheduled work: `CronCreate` reports on a job that was just scheduled, and `CronList` reports on all scheduled jobs.

A `CronCreateOutput` always has three fields: the job's `id`, a human-readable `humanSchedule`, and the boolean `recurring`. The optional `durable` flag tells you where the job lives. When it is true, the job is persisted to `.claude/scheduled_tasks.json`. When it is false, the job is session-only.

The next run time comes back in the optional number `nextFireAt`, in epoch milliseconds. Jitter, the offset applied to the scheduled time, is already part of that number, so the value is the moment at which the job is set to run. You need both TypeScript Agent SDK v0.3.299 or later and Claude Code v2.1.299 or later to receive it.

Two further optional fields depend on the kind of job. For recurring jobs, `maxAgeMs` is the age at which the job ends, and it requires Claude Code v2.1.330 or later. When the new job is one-shot, `otherOneShots` lists up to 10 other session-only one-shot jobs that haven't fired yet, each given as `id`, `humanSchedule` and `prompt`.

`CronList` returns an object with a `jobs` array that combines durable jobs from `.claude/scheduled_tasks.json` with session-only jobs from the current session. Each entry has `id`, `cron`, `humanSchedule` and `prompt`, and it may have `recurring`, `durable` and `nextFireAt`. The `durable` field follows a different convention here than at creation: a session-only job carries `durable: false`, and a job read from disk omits the field.